**New admin here. Some developers have a personal Claude login or API key on their laptops. Does that get sent to our gateway?**

Not while the terminal uses your connection, meaning the provider or gateway set on the **Connection** page of the Enterprise Admin Console. During that time, Claude Code keeps the developer's own Claude login or API key away from the gateway.

The guarantee covers only sessions that use your connection. If Claude Code in the terminal can't use your gateway or base URL, for example because the **Helper script** is missing from the computer, the session uses the provider and credentials set on the computer. Those can be the developer's own login or key, even when `ANTHROPIC_BASE_URL` on the computer is your gateway's address.